**`agent.thread_message_received` on a child stream**

`agent.thread_message_received` means that a message from another thread arrived on the thread being streamed. On a subagent's own stream in Claude Managed Agents (beta), that message can be the assignment itself: the task that the primary stream shows as `agent.thread_message_sent` appears on the child's stream as `agent.thread_message_received`. A rule such as "received means a subagent finished" is therefore wrong for any code that reads a child stream, where the event may mark work being handed over.